**Access request template: asking for a Claude Tag API key**

A developer who wants to automate Claude Tag, Claude's role as a teammate in Slack, needs a key that the organization's primary owner creates. The message below can be adapted for that request.

> Hello Dana,
>
> Our platform team would like to use the Claude Tag API. It is in beta and open only to Claude Enterprise organizations such as ours. We have two goals for this quarter. First, Claude should be turned on only in Slack channels we have approved. Second, we want to audit Claude Tag settings from a script. Later we may keep the configuration in version control or manage it with Terraform, and we may script which tools a channel receives.
>
> As primary owner, could you create an Enterprise Admin API key for us? The audit work needs the `read:claude_tag` scope. Turning Claude on in approved channels is a change, so the key needs `write:claude_tag` too.
>
> Could you also confirm that Claude Tag is already set up with at least one Slack workspace or Enterprise Grid? The API depends on that connection, and connecting a workspace is one of the tasks that stay in claude.ai, so our code can't do it.
>
> Thanks,
> Marco

Once the key arrives, place it in the `ANTHROPIC_API_KEY` environment variable, which is where Anthropic's sample code reads it from. Every request must also send `experimental-claude-tag-2026-10-21` in the beta header. The SDK and the `ant` CLI supply that value automatically, while a hand-written HTTP client has to set it on each call.